Message Batch troubleshooting on Claude Platform follows a five-point checklist. The total request size must stay within 256 MB, or a 413 `request_too_large` error might be returned. Every request must name a supported model. Each `custom_id`, the developer-assigned request label, must be unique in the batch. Fewer than 29 days must have passed since the batch's `created_at` time. Finally, confirm that the batch was not canceled.